**What checkpoint restore relies on in Claude Code**

Restoring a checkpoint in Claude Code draws on pre-edit snapshots of the files Claude modified. Those snapshots sit on disk as plaintext and are cleared after the `cleanupPeriodDays` retention period. Starting with v2.1.359, the same location can also contain copies of some gitignored `.env` files that came from removed worktrees. The per-session directory holding both kinds of file is `~/.claude/file-history/<session>/`.